**Express admin setup: checks that should succeed**

Express admin setup is the recommended Enterprise Managed Auth step in which Claude registers a trusted issuer with a connector's server after an administrator clicks **Connect**. Enterprise Managed Auth is available on Claude Team and Enterprise plans. Before launch, the developer checks three things. An administrator should get a passing connection test with each kind of issuer, identity provider-issued and Claude-issued. Every redirect back to Claude should carry `iss` as the server's metadata advertises. A run with a different issuer should replace the current issuers.